What messages mean and how messages travel are handled separately in the Model Context Protocol (MCP). On the inside, conceptually, sits the part that defines message structure and semantics, known as the data layer. Around it is the part responsible for the channels that carry data between clients and servers, known as the transport layer. These two layers make up MCP.